**Do I have to register an Azure AD application and pass its client ID before the Claude API can use a Key Vault key? I was told that step is mandatory.**

It isn't mandatory. In the Azure `provider_config` of `POST /v1/organizations/external_keys`, `client_id` is an optional field that holds the Azure AD application (client) ID. When you leave it out, Anthropic's multitenant app is used. Provide `client_id` only if you are using a single-tenant app registration in the customer's directory.

The fields that an Azure Key Vault external key does require are `type: "azure"`, `key_name`, `tenant_id` and `vault_uri`.